A developer at a music streaming company reused a URL-safe token decoding helper to load the secret for her Claude request screener. It worked with a simple test secret, but with the real one every signature check fails.

The screener is an AI security server for Inference hooks, a Claude Enterprise feature, and the helper is the problem. The signing secret is the value after the `whsec_` prefix, encoded with the standard base64 alphabet that uses `+` and `/`. A URL-safe decoder derives the wrong key bytes whenever the secret contains either character, which is most of the time. In Python, strip the prefix and use the standard decoder:

```python
import base64

key = base64.b64decode(secret.removeprefix("whsec_"), validate=True)
```

The signature in the `webhook-signature` header uses the same standard alphabet, so the computed HMAC should be encoded with `base64.b64encode`.